**Q: I never remember my insurance details, and I honestly have no idea how much I've been paying for care. Would the Flexpa connector for Claude help with that side of things?**

It covers both. For insurance coverage, the Flexpa connector for Claude lets you ask about your plans, member IDs, group numbers and plan type. For claims and costs, you can ask about your medical claims and pharmacy claims, what you paid, and a spending summary.

After you authorize Flexpa to access your record, you ask in plain language. Questions such as "What is my member ID?", "What type of plan do I have?" or "What did I pay on my pharmacy claims?" fall within the categories that Flexpa lists in the Claude marketplace.